An administrator just added a host key for the Claude Desktop older-servers change (Claude for Government or third-party, 3P), and her check now warns `REMOTE HOST IDENTIFICATION HAS CHANGED`:

```bash
ssh -o "KexAlgorithms=-diffie-hellman-*,mlkem*,sntrup*" -o "HostKeyAlgorithms=-ssh-dss*,ssh-rsa*" -p 22 git.example.com
```

On the server itself, not over this connection, she gets the fingerprint of the key type the warning names. For an ECDSA key on Linux or macOS:

```bash
ssh-keygen -lf /etc/ssh/ssh_host_ecdsa_key.pub
```

If it doesn't match the warning, she stops and contacts the security team. If it matches, she removes the saved key on her computer, using the host name the warning shows and including any port other than 22:

```bash
ssh-keygen -R git.example.com
ssh-keygen -R "[git.example.com]:2222"
```

She reruns the check and trusts the server only if the prompt shows the same fingerprint. Had nobody added a key, she would remove nothing and contact security.